Authentication events, API key lifecycle events, and admin activity in a Claude Platform organization appear in its audit logs. To work with those logs for compliance or SIEM (security information and event management) purposes in Datadog, a security team uses Datadog's Claude Compliance integration, built on the Claude Compliance API. Claude Platform customers contact their Anthropic sales team about setup, and prompts and model responses are not part of the data the API exposes for that product.